A smoke test that sends one Claude request with a customer's ID attached, sees it succeed and declares attribution working has a gap on two platforms. Success there doesn't establish that the ID corresponds to a real user profile, the record created to represent an end customer. The test has shown that the request went through and nothing about the match. The platforms where user profile IDs go unconfirmed in this way are Vertex AI and Amazon Bedrock.